An engineer weighing a move to a new advisory firm asks the advisor how her money would be invested, what it would cost and what it might return. The advisor hopes the intake tool can answer, but the prospect-intake skill in Anthropic's Claude for Financial Advisors plugin puts all of that out of scope. It produces no proposed allocation, fee schedule or expected-outcomes modeling. It prepares no transition/ACAT paperwork, and it makes no performance projections or return assumptions. The skill is the intake step only: it cleans a prospect's account files and returns a summary, a handoff and a memo on next steps. The full proposal is a separate next step, which the firm's analyst team builds from the Analyst Handoff, the internal document listing each account's line items. The advisor's route to those answers is that handoff and the analysts' proposal.